**Is `row.cost.amount` in dollars? I'm building an October 2026 table with one line per child organization in Python.**

It's in cents, as a decimal string, so `"41280.000000"` means $412.80. This call to the beta Usage and Cost Analytics API produces your table, provided the client authenticates with a `read:analytics` key created at the parent organization level:

```python
import anthropic

client = anthropic.Anthropic()

rows = client.beta.organization.analytics.cost.list(
    starting_at="2026-10-01T00:00:00Z",
    ending_at="2026-11-01T00:00:00Z",
    group_by=["organization_id"],
    limit=100,
)

for row in rows:
    print(f"{row.group.organization_id}: {row.cost.amount} cents")
```

`ending_at` is exclusive, which is why November 1 closes the range. The SDK sends the beta header and fetches further pages as the loop runs. Child organizations with HIPAA readiness enabled won't be in the output, and nothing in the response reports their absence.